An engineering manager at a fitness company is about to approve an update to the library behind the app's live workout classes. He wants a short list of checks his team should finish before release.

The partner-built Zoom plugin for Claude, in the repository anthropics/knowledge-work-plugins, has one. Its Version Drift page for the Flutter Zoom Video SDK gives a five-step upgrade checklist:

1. Compare wrapper version metadata and changelog with actual package content.
2. Re-validate API enum names and helper method signatures.
3. Re-test lifecycle: init -> join -> media -> leave -> cleanup.
4. Re-check event constants and error handling mappings.
5. Re-run smoke tests for chat/share/recording/transcription if used.

The checklist exists because the Flutter wrapper, the native SDKs and the documentation can drift independently of one another. The last step applies only to the features that the app uses.